# Proceed or search again? The verification gate in the earnings-analysis skill

The earnings-analysis skill in Anthropic's anthropics/financial-services repository (earnings-reviewer plugin) puts a mandatory verification between finding an earnings release and working with it. The skill's workflow describes using outdated earnings data as "the #1 mistake in earnings analysis," and it tells Claude that training data is outdated, that earnings figures from training must never be used, and that the newest materials have to be found by active search.

**Proceed only when every item is true:**

- Today's date has been written down.
- An active search was made using "latest earnings" or "most recent earnings."
- The earnings release date has been found.
- The arithmetic confirms that the release is within 3 months of today.
- The quarter was not assumed from today's date alone.
- The actual press release confirming the quarter or period has been seen.
- The earnings materials have been opened and read, not just assumed to exist.

**Stop and search again if any one red flag is present:**

- The release date is more than 90 days old.
- The choice of quarter rests on expectations rather than on what the search found.
- No press release or filing confirming that the quarter exists has actually been seen.
- Training data was used without a search.
- The exact release date cannot be stated.
- The release dates from 2023 or earlier when today is in 2024 or later.

A single red flag means the wrong quarter was obtained. The same verdict follows from the three-month rule: a release that falls outside the last 3 months is treated as the wrong quarter, and Claude is told to search again instead of continuing with it.